**Paging through uploaded files after version 0.45.0**

Carlos runs a nightly PHP job that inventories the files his architecture firm has uploaded to the Claude API. His hand-made loop checks `hasMore` and passes `lastID` as `afterID`, and it broke after an upgrade of the Anthropic PHP SDK.

Since version 0.45.0 (2026-08-31), the beta Files listing returns a different page type:

```php
$page = $client->beta->files->list(); // Anthropic\PageCursor
```

An `Anthropic\PageCursor` has `data` and `nextPage`, and the call paginates with `page` / `ids`. It replaced `Anthropic\Page`, which had `data`, `hasMore`, `firstID` and `lastID` and paginated with `beforeID` / `afterID`.

Carlos has two ways to fix the job. He can rewrite the loop around `nextPage` and `page`, or he can iterate with `pagingEachItem()`, which the release left unchanged. Code that already used `pagingEachItem()` needs no change to how it iterates.